Watching each tool call as it is dispatched in a self-hosted managed-agents session calls for the session-level runner in Anthropic's Go SDK. It picks the `anthropic.BetaTool` that matches each call the session is waiting for, executes it, posts the outcome, and yields the call to your code. Heartbeats for the work item are outside its job and belong to the worker from `environments.NewEnvironmentWorker`. The helper is `client.Beta.Sessions.Events.NewToolRunner`, and it should be paired with a deferred close:

```go
runner := client.Beta.Sessions.Events.NewToolRunner(ctx, sessionID, anthropic.SessionToolRunnerOptions{ /* ... */ })
defer runner.Close()
```